Build-connector, a skill in Anthropic's Small Business plugin, tells Claude not to oversell how reliable a new connection is. A custom connector is not a first-party integration, and an owner who believes it is one will not investigate when their data quietly goes stale. Claude is therefore to explain how the connection can break, for example through a token that expires or a vendor that changes its API without warning.